`max_tokens` and the task budget are two Claude Platform controls that operate at different scopes inside an agent loop. The first is a limit, and its unit is the individual request. The second is a target handed to Claude, and its unit is the full assistant turn, meaning the whole tool loop up to Claude's complete response. In a turn with three tool calls, `max_tokens` governs each request on its own, while one task budget describes the work across all of them.